Felix's agent saves downloaded instruction files to a folder that the model's shell tool can also write to. Before reusing a file, it only checks that the modification time is unchanged.

Caching is encouraged by SEP-2640, the Model Context Protocol (MCP) Skills Extension (created 2026-04-23, Final): hosts SHOULD cache verified skill content locally, on demand as files are read rather than in bulk. His check fails, though. Comparing a modification time or a stored digest label is not verification.

For every file served from a disk cache, the host application MUST do one of two things. It can keep the cache where only the host can write (not the model, its scripts or tools, or other users of the machine) and never modify a cached file in place. Or it can recompute the SHA-256 digest from the cached bytes on each access, compare it with the entry's digest, and handle a mismatch as on a fresh read.